**One of my project's threads wrote a report file, and Claude also set up some recurring job. Where do I find those in a Claude Code project?**

Both are in the Overview pane beside the project conversation. For the report, click the **Context** tab next to **Threads**. It holds the files and folders you added along with the files produced by threads, the sessions Claude starts for each task.

For the job, click the **+** after the tabs and select **Scheduled tasks**. That view lists the cloud scheduled tasks Claude set up from this project. If the pane is closed, reopen it with the side panel button at the top right. Projects are in public beta for Pro, Max, Ultra, Team, and Enterprise plans.